**`invocation_count` in Get Skill Usage**

`invocation_count` reports the total number of times a skill was invoked on the requested day. It appears on rows from the Claude API endpoint Get Skill Usage (`GET /v1/organizations/analytics/skills`), which requires a Claude Enterprise plan and a `read:analytics` API key. The field is the true number of uses, whereas `distinct_user_count` is the number of users, and it is the skill analog of the plugin `invocation_count`. It is null when invocation reporting is not enabled for the organization. Date-range rollup mode (`starting_date`/`ending_date`) returns the window's sum directly.